**Adding code when there is nothing to replace**

A new helper function that belongs after line 15 of a module displaces no existing text, so quoting a string from the file is unnecessary. In the Claude Messages API's text editor tool (`str_replace_based_edit_tool`, type `text_editor_20250728`), such an addition can be addressed by position: a line number says where, and the new text lands after that line. This is the `insert` command, with the number in `insert_line` and the content in `insert_text`. An edit addressed by exact existing text is `str_replace` instead, which relies on `old_str`.